Upgrading to Claude Sonnet 5.5 was Anthropic's advice for anyone still using the Sonnet model that left the Claude API on November 30, 2026. From that date, all Claude API requests naming `claude-sonnet-4-5` or the dated ID `claude-sonnet-4-5-20250929` fail with an error. The retired model is Claude Sonnet 4.5. Developers who reach it through another platform can find the dates for that platform on the Model deprecations page.